**The API matches my delayed tool output to the right call by the job ID in `content`, correct?**

No. For async tools on Claude's Messages API, the link is `tool_use_id`. After you've answered a call with `status: "running"`, you deliver its output as a late result: a new `tool_result` block in your next `user` message that carries the original call's ID.

```json
{
  "type": "tool_result",
  "tool_use_id": "toolu_01",
  "content": "Job 44: build finished with 2 warnings."
}
```

This block has no `status`, which is allowed because it's the call's final result. The job ID in the text has a different purpose: when several calls run at once, repeating it can help Claude tell which call the output belongs to.